**I assumed the Zillow plugin for Claude has a single Zestimate tool that returns a home's value. Is there anything more than that?**

There is more than one. Four of the nine tools in Zillow's Claude marketplace listing are named for Zestimates, which is Zillow's term for its estimates: `get_zestimate`, `get_rent_zestimate`, `get_zestimate_history` and `get_zestimate_info`. The listing's description says the plugin lets users "access Zestimate home value estimates." Beyond the plain `get_zestimate`, the other three names add a qualifier, one for rent, one for history and one for info. All four share the `get_` prefix, which none of the plugin's other five tools use.